Bus-depot dispatchers use two internal systems without public addresses: a route database reachable from the shell, and a ticket tracker behind a private MCP server. A developer wants one agent to use both.

Claude Managed Agents (beta) reaches them by separate paths. With a self-hosted sandbox, a worker program on depot machines runs the bash and file tools, plus any custom tools it serves, inside the network, which covers the route database. MCP servers are another matter: Anthropic makes those connections, not the worker, so self-hosting alone doesn't open the tracker.

The tracker needs an MCP tunnel, which works with a cloud environment or a self-hosted sandbox. MCP tunnels are in research preview, require an access request, and are available only on the Claude API.